Claude's built-in browser, which runs in the side panel of the Claude desktop app, is separate from users' own browsers. In the built-in browser, Claude doesn't see logins from those other browsers unless users choose to import them. The accounts that it works with are therefore the ones users sign in to there or import. Team and Enterprise organizations can allow or block that import.